**Q: If I connect DocSend to Claude, does Claude get to ignore the permissions we already set up? I assume it can see everything in the account.**

That assumption is mistaken. The Claude marketplace listing for the DocSend connector states that Claude works with your authorized DocSend data while respecting your existing access controls. The data it can work with covers five kinds of things: Spaces (the DocSend containers that hold shared content), the content itself, links, permissions, and engagement data. The word "authorized" matters: the connector operates on what you are authorized to use in Dropbox DocSend, and the access rules already configured there continue to apply when Claude acts on your behalf.